**Recognizing the left-out tool warning in the TypeScript Agent SDK**

A developer using `createSdkMcpServer()` in the TypeScript Claude Agent SDK may see a warning that begins like this, with the tool and server names filled in:

```text
Tool "<name>" on SDK MCP server "<server>" was left out of the server's tool list, because its input schema cannot be converted to JSON Schema
```

Read past the first sentence, because the remainder includes the conversion error's message if there is one, followed by guidance on what to check and change. Under Node.js this message is the process warning coded `CLAUDE_SDK_MCP_TOOL_SCHEMA_UNCONVERTIBLE`.